**`is_error` on a `"success"` result (Claude Agent SDK)**

`is_error` can be true on a Claude Agent SDK `ResultMessage` even when `subtype` is `"success"`. Result handling consequently needs three branches. `"success"` with `is_error` true is an error, and `message.result` holds its text. `"success"` without `is_error` puts the final output in `message.result`. Any other subtype means that the run stopped. In Python:

```python
if isinstance(message, ResultMessage):
    if message.subtype == "success" and message.is_error:
        print(f"Error: {message.result}")
    elif message.subtype == "success":
        print(message.result)
    else:
        print(f"Stopped: {message.subtype}")
```